`drop_block_probe.py` and `prefix_diff.py` divide the work of a Claude API preserved-thinking migration, which finds edits that invalidate `thinking` blocks on models such as Claude Fable 5.2. The probe replays a captured conversation with the controls turned on and records what the API dropped and why, per turn and per conversation. The diff script compares consecutive request bodies in the parts the check compares and names the difference in the API's own vocabulary. Its `--scan` option greps a repository for the usual culprits.